Where should the second attempt live? An architect designing a real-estate listing generator wants declined requests to get another try on a different model, and is sketching a custom proxy to catch and resend them.

Claude Platform already has two ways of doing this, both called fallback, meaning that a fallback model takes over a refused request. Server-side fallback is set up through the `fallbacks` field of the API request. Client-side fallback is middleware in the SDKs, with its own retry rules and with names and options that are given for each SDK. The choice decides what the architect works with. On the server side, that is the rules of the `fallbacks` field and the responses that come back after a fallback. On the client side, it is the middleware for the language in which the listing generator is written.